An engineering manager asks Yusuf, who operates the company's Claude Code runners, how many sessions begin on the web, on the desktop, on iPhones, or from schedules. He has been polling colleagues in chat to find out.

Claude Code self-hosted environments, in public beta on Team and Enterprise plans, expose the answer as `CLAUDE_RUNNER_CLIENT_PLATFORM`, which requires Claude Code v2.1.229 or later. The variable names the client surface that created the session, with values such as `web_claude_ai`, `desktop_app`, `ios`, `claude_code_cli`, or `scheduled_trigger`. Anthropic records it once, at session creation, so the wrapper script that launches Claude Code and every lifecycle hook read the same value.

Yusuf can tally it for adoption analytics or use it as a label. He should not grant or deny anything based on it, since it isn't an authorization signal. His script also has to cope with the variable being unset, which happens when the session has no recorded or recognized surface.